**`ArgumentError` from `client.beta.messages.tool_runner` in Ruby after bumping past v1.74.0. The only unusual keyword is `compaction_control:`. Fix?**

That keyword is the cause. It configured client-side compaction (summarizing a long conversation through an extra request from your code), and it stopped working in v1.74.0 of the Claude Ruby SDK, where passing it raised `ArgumentError`. The SDK version for API version `2026-10-21` removes the option. Replace it with server-side compaction, a beta in which the Claude API writes the summary itself:

```ruby
# Before
runner = client.beta.messages.tool_runner(
  # ...
  compaction_control: {enabled: true, context_token_threshold: 100_000}
)

# After
runner = client.beta.messages.tool_runner(
  # ...
  betas: ["compact-2026-01-12"],
  context_management: {
    edits: [{type: :compact_20260112, trigger: {type: :input_tokens, value: 100_000}}]
  }
)
```

Keep `value` at 50,000 or higher, since that is the minimum trigger threshold.